The build pipeline for a craft brewery's tasting-notes add-on is written, but the developer has no credential to give it and isn't sure whom to ask.

The pipeline will call the Plugins API, which manages the plugins in a Claude Enterprise organization, and that API has two prerequisites. First, the brewery must be on a Claude Enterprise plan. Second, the organization's primary owner creates an Enterprise Admin API key. The owner does this in claude.ai by opening **Organization settings** and then **API**, at https://claude.ai/admin-settings/api-access.

The developer's request to the owner should name the scopes, meaning the permissions attached to the key: `read:plugins`, `write:plugins`, or both. Uploading uses `POST` endpoints, which accept `write:plugins`. If the pipeline also lists existing versions with `GET` calls, asking for `read:plugins` as well covers that. Two other scopes also allow reads.